**Q: We're moving Claude Code to the Enterprise Admin Console, so I assume `forceLoginMethod` should be `console` in our managed settings?**

No, that value blocks the sign-in. If the computer's managed settings set `forceLoginMethod` to `console` or to `gateway`, Claude Code refuses the sign-in to your organization. The same happens if the managed settings contain `forceLoginGatewayUrl`. Before developers sign in from the terminal, go through the managed settings on their computers, remove `forceLoginGatewayUrl`, and make sure that `forceLoginMethod` has neither of those two values.